To see who can use an organization-owned plugin in Claude Enterprise, read the settings it holds, most recently created first. If no organization-wide entry appears, the plugin is still following its marketplace's default. Narrow the results to `organization` or `rbac_group` entries with `target_type`. An Enterprise Admin API key with `read:plugins` can make this Plugins API request, which is `GET /v1/organizations/plugins/{plugin_id}/installation_settings`, or `installation_settings.list` in the Python SDK:

```python
client = anthropic.Anthropic()

for setting in client.organization.plugins.installation_settings.list(
    "plugin_01Hq3vX8kZcN2mB7pR4tY9wL"
):
    print(setting.installation_preference)
```